**Comparing the agent mappings in the Claude Tag gateway sample**

After verifying a token, the Claude Tag Custom Gateway sample (GitHub: anthropics/claude-tag-wif-gateway-sample) maps its claims to a principal, an identity in your own system. Token subjects start with `wimse://`, the Workload Identifier URI form that the IETF WIMSE working group defines in draft-ietf-wimse-identifier. The gateway checks that scheme, which is a single named constant in `gateway/constants.py`. Three mappings are available.

| Mapping | What it matches | Checks the organization |
|---|---|---|
| Subject pin | The full identifier exactly, as the draft specifies | Yes |
| Optional `organization_principals` | One organization's complete prefix, anchored at `/agent/`, as a deliberate policy exception to exact matching | Yes |
| Optional channel mapping | A channel ID, and not the identifier at all | No |

The first two form the gateway's cross-organization barrier, because each pins your own organization in the `sub` claim. A channel mapping bypasses that barrier, which is why the sample's README lists it among the known limitations deliberately accepted and advises subject pins. The audience check is no such barrier: a token minted for another organization can carry your gateway's audience.

All three mappings sit behind the same signature rules. Only ES256 is accepted, with `alg=none` and algorithm-confusion attempts refused ahead of key lookup. The `iss` claim has to equal an accepted issuer exactly, or the token is refused at that same early stage. Because keys are held separately for each issuer and selected by `iss`, one issuer's keys are never used to check a token from another.